**Our failover upstream has its own price row, yet developers' Claude Code never shows that rate. What exactly does the gateway send to clients?**

A Claude apps gateway on Claude Code v2.1.268 or later sends rates through `modelPricing`, a managed setting in the policies it serves. Unless a policy's `cli` block already sets `modelPricing`, the gateway adds two things: the `pricing.multiplier`, and, for every model ID a client can request, the override row of the first upstream that serves that ID.

A rate that only a failover upstream charges stays on the gateway and isn't sent to clients, which explains what you see. One further exception applies: if the first upstream serving an ID has a `groups` list, no row is added for that ID.